**How does the Flipsnack connector for Claude authenticate? I assume it only sees the account I log in with.**

That assumption is correct. You sign in with your Flipsnack account through OAuth, and every call the connector makes is limited to the account you signed in with. The calls themselves go through Flipsnack's own API. So when Claude lists flipbook collections, reads analytics or updates a title through the connector, it acts within that one signed-in account. Using the connector also requires admin access to a Flipsnack workspace on a paid plan.